`claude_plugin_archive_accessed` marks, on the Compliance API Activity Feed, a download of a member-owned plugin's archive through the Claude Enterprise Plugins API. It identifies the key (as `api_actor`), the plugin, its marketplace, the version and the owning member by ID, and includes no names. A repeat download can add another event. The feed is not a full list of downloads: files are returned even when nothing is recorded, and organization-owned plugins' archive downloads are not recorded at all.